An import error stops the container build for a ski resort's snow-report agent. The Python service that receives Anthropic's notifications fails on its fourth import line, and the image installs only the plain `anthropic` package.

The service is a webhook handler for a self-hosted worker in Claude Managed Agents (beta), and its imports match Anthropic's Python sample:

```python
import asyncio
import os
import anthropic
import standardwebhooks  # installed by the anthropic[webhooks] extra
```

The `standardwebhooks` module comes with the `anthropic[webhooks]` extra, so the fix is to list `anthropic[webhooks]` as the dependency in the image. The handler needs the module for its exception class: `client.beta.webhooks.unwrap()` raises `standardwebhooks.WebhookVerificationError` when an incoming payload's signature fails verification, and the handler catches that class by name to answer 401.